**What to prepare before asking Anthropic for help**

An operations manager at an architecture studio has spent the afternoon trying to get Claude set up on a designer's workstation. Setup keeps failing, and she has drafted an email that says only "it doesn't work, please advise."

For Claude Desktop on third-party (3P), the step that comes before requesting support is generating a diagnostic report, a `.zip` file holding the configuration state, application logs, and environment details needed to investigate. On the designer's workstation she opens **Help → Troubleshooting → Generate Diagnostic Report**, clicks **Export to file**, and saves the `.zip`.

Next she reviews the files inside it. Conversations aren't included, but log lines can quote text from files, messages, or tool output and can name files, folders, chats, and tasks. After that review, she sends the `.zip` file to her Anthropic representative.